A small agency built a theater-listings assistant in which Claude reads show pages from links. A client asks whether the same app could move to another cloud later without losing that ability.

The ability is the web fetch tool, and it is stable on four platforms: the Claude API, Claude Platform on AWS, Claude Models on Google Cloud (Anthropic managed) and Microsoft Foundry. On Microsoft Foundry, deployments hosted on Azure get only the basic version, `web_fetch_20250910`, without dynamic filtering, the feature in which Claude runs code to trim a page before it enters context. Deployments hosted on Anthropic support all versions.

The choice of model can shorten the list. For Claude Mythos Preview, web fetch is available on the Claude API and Microsoft Foundry, so a listings app on that model has those two destinations.